**In one breath: what can Claude Viewer do with agents, sessions, environments and vaults? This is Claude Models on Google Cloud (Anthropic managed).**

It can read them and nothing more. Across those four resources, `roles/claude.viewer` (Claude Viewer) holds eight Google Cloud IAM permissions, a `get` and a `list` for each:

- Agents: `agents.get`, `agents.list`
- Sessions: `sessions.get`, `sessions.list`
- Environments: `environments.get`, `environments.list`
- Vaults: `vaults.get`, `vaults.list`

Anything else on these resources, such as `agents.create`, `sessions.update`, `environments.processWork` or `vaults.verify`, comes only with `roles/claude.user` or `roles/claude.admin`. A Viewer who calls one of those routes gets an HTTP 403 error from Google Cloud. Reading still reaches a long way: `sessions.get` exposes every session's full event history.